Multi-turn history growth is the usual suspect when an estimated Claude API baseline fails to match real spending. The term describes how the conversation history in a chat or agent workload gets longer with each turn. An estimate of cost per task built from a single turn tends to leave that growth out. Whenever a monthly bill is known, comparing it with the estimate is the sanity check, and a divergence usually means the estimate should be redone with later turns counted.